Closing the tab midway through a long report and clicking "try again" is common among the analysts who use Mei's internal tool. She noticed that the retried report was charged in full and that a tool ran a second time.

Her app uses a message thread (beta) in the Anthropic TypeScript SDK with automatic resuming, where `betaAutoResumeMiddleware` finishes turns that stop early. After an automatic resume fails, or after the code leaves its stream, trying again starts the call over. Output is billed again, and tools can run again.

Some state remains. The thread keeps that call's container, and it keeps the call's `system` and `tools` if that call created the thread. Mei passes the call's other params and options again on the retry, because those are not kept.